Help with common issues, error codes, CORS and CSP, or browser compatibility in the Zoom Cobrowse SDK is kept in a `troubleshooting/` folder. API, settings, event and error references, plus crawled copies of official Zoom docs, are in `references/`. Working code samples live in `examples/`, and explanations of the two roles pattern, session lifecycle, JWT authentication and distribution methods are in `concepts/`. Step-by-step setup is in `get-started.md`, and reading begins at `SKILL.md`. All of these sit inside `cobrowse-sdk/`, the directory of the zoom-cobrowse-sdk skill in the Zoom plugin for Claude.